**Q: Is the batching nudge for Claude Fable 5.1 useless unless I opt in to `mid-conversation-system-clear-at-2026-08-21`?**

It's usable either way; only the placement changes. That beta header enables turn-scoped system messages, the `role: "system"` entries with `clear_at: "next_user_message"` that carry the nudge when the beta is on. Without it, skip the system entry and put the sentence inside the user message that returns your tool results, as a text block positioned after all of the `tool_result` blocks.

The content of that user message then runs in this order:

1. One `tool_result` block for each tool call.
2. A text block reading "First privately list what you need next; then request every item that doesn't depend on another's result in this one response."

The sentence asks Claude Fable 5.1 to issue independent tool calls together.